**How long a Claude prompt cache entry lives**

Prompt caching on the Claude API stores a processed prompt prefix so that later requests beginning with the same bytes can read it at a reduced price. Each entry has a time to live (TTL), selected in the `cache_control` marker:

```json
"cache_control": {"type": "ephemeral"}              // 5-minute TTL (default)
"cache_control": {"type": "ephemeral", "ttl": "1h"} // 1-hour TTL
```

The TTL is not a fixed deadline set when the entry is written. Whenever a request reads the entry, its timer restarts, and the refresh adds no charge beyond the read. This holds for the 5-minute and the 1-hour TTL alike.

The clock runs from the moment the writing or reading request starts, not from the moment its response completes. Time spent generating is therefore deducted from the lifetime. If a response takes 4 minutes to generate, the next request has roughly 1 minute left in which to begin before a 5-minute entry is gone.

These two rules determine the quantity that matters when picking a TTL: the start-to-start gap between requests that share the prefix. Three ranges cover the cases. Below 5 minutes, use the 5-minute TTL. From 5 to 60 minutes, use the 1-hour TTL. Beyond an hour, neither one helps directly.

The first range covers continuous traffic and agent loops whose turns finish generating in well under 5 minutes. Each request arrives while the entry is still alive and renews it, so a 5-minute entry can stay warm indefinitely. Selecting the 1-hour TTL for such traffic produces no additional hits. Its only effect is a cache write billed at 2× the base input price, against 1.25× for the 5-minute TTL, which makes the default strictly cheaper.